A compartment ID is a UUID that Anthropic assigns to each workspace for encryption. It matters for customer-managed encryption keys (CMEK), the feature in which your own key wraps the data keys encrypting your stored Claude data. When that key lives in AWS KMS, its key policy can name workspaces using their compartment IDs. The compartment ID is a separate value from the workspace ID, which is the identifier beginning with `wrkspc_`.